Two claude.ai projects named Market analysis and Contract review might both be paid for by one cost center. A Claude Enterprise organization records that by giving each project the same label, with `cost_code` as its key and `CC-4410` as its value. This key-and-value label is called a project tag. The organization applies it to the project, and the beta reports by project tag in the Usage and Cost Analytics API then total spend under each value.